**Q: My understanding is that if I give Claude a GSE number with the nextflow-development skill, it's meant to start downloading everything straight away. True?**

That's mistaken. The GEO/SRA reference in the nextflow-development skill of Anthropic's bio-research plugin instructs Claude to always fetch study info first, so the user can see what data is available. It also instructs Claude to get confirmation before downloading: present the sample groups with their sizes, then ask which subset to download using AskUserQuestion. The reference gives this example:

```
Question: "Which sample group would you like to download?"
Options:
  - "RNA-Seq:PAIRED (42 samples, ~87 GB)"
  - "RNA-Seq:SINGLE (7 samples, ~4.5 GB)"
  - "All samples (49 samples, ~92 GB)"
```